The refusal-fallback middleware in the Anthropic SDK has a limit that applies to streaming. Its usual job, after you register it, is to take a request that Claude declined through `client.beta.messages` (Python spelling) and send it to a fallback model. For a streaming request, it can instead return the refusal, marked `stop_reason: "refusal"`, to your code and skip the resend. Having an untried fallback model left doesn't prevent this outcome. A streaming handler therefore still needs its own check for that stop reason.